Late one evening, a taxi driver who owns a rental flat in Madrid has seen an indicative yearly price for landlord insurance in a chat with Claude. He likes the figure and wants to pay and be insured straight away.

He cannot finish the purchase there. The ARAG Spain connector for Claude does not issue policies, collect payments, submit applications or leads, manage claims or confirm insurance acceptance. The price he saw is therefore not a policy, and no application or lead has been sent on his behalf.

What the connector offers is a route to ARAG. A user who wants to learn more or continue the purchase process is given approved ARAG Direct Sales contact details and opening hours. The driver can note both and get in touch with ARAG Direct Sales when it is open.